**Q: Quality on our Claude pipeline is a bit short. Should the next sprint go to a two-model design?**

Probably not yet. Tune one model before you add a second.

Start with an effort sweep: run your tasks on the model you already use at several effort levels, and record score and spend for each. Most workloads end there, because some effort setting on the current model does the job.

If the sweep still shows a gap, the next step is also single-model: price the stronger Claude model running alone at low effort. Only after both experiments do you have a baseline for judging an advisor or orchestrator pairing, which is worth building only if it beats the single model's whole curve of score against spend.